Tomás runs IT for a publishing house, and one of the editors has taken on new duties that call for a different standing in the company's Claude organization. He wants to change what she is in the organization without taking her out of it. In the Claude platform's beta organization Users API, the endpoint for this is Update User, which updates a member's organization role.

```
POST /v1/organizations/users/{user_id}
```

Tomás puts the editor's user ID where `{user_id}` appears and sends the request with the `POST` method. The method matters, because the same path serves three endpoints: `GET` retrieves the member (Get User), `POST` updates the member's role (Update User), and `DELETE` removes the member from the organization (Remove User).